**Fleet view: shared failures**

The fleet view in the live pane of Claude Code's code-modernization plugin groups agent failures that share a cause. It folds out paths, numbers and quoted values, and folds together one cause that is worded differently per command, then lists the failure with an example of what the failing calls were aimed at. A bare exit code or a malformed call is not counted as a cause. The transcript reports the failure once it is a pattern for a fleet that size (three agents, or one in twenty) and once more if it spreads fivefold, since one cause across agents belongs in the playbook, not in each agent.